A financial analyst admits that he makes many recommendations from whatever happens to be open in his browser. Digging through older files and message threads takes too long, so he puts it off or skips it.

Anthropic's Claude Cowork product guide names two benefits that apply to him. Claude Cowork is a version of Claude that reads files on the user's computer and uses connected work apps. The guide says it gives users hours back in their week, because Claude tackles the context-gathering and tedious work they would usually skip or push off. It also says decisions become grounded in everything relevant, "not just the three tabs you happened to have open." By the guide's account, the background digging the analyst avoids is the kind of work Claude takes on.